On his first day building a quiz card for a language school, Diego asks Claude to start a quiz. The conversation shows that his tool ran, and the space where the card belongs is empty. He wonders whether he has hit something rare.

He hasn't. An invisible app under a visible tool call is the most common issue when developing MCP Apps, the interfaces that Claude displays for MCP tool calls. There are two usual causes, and Diego should check both.

The first is a missing `app.connect()` call. The app has to call `app.connect()` in vanilla JS, or `useApp()` in React, to establish communication with Claude Desktop.

The second is an iframe with zero height. The app is loaded in an iframe and needs a non-zero height to be seen, so its root element needs explicit dimensions or content that gives it height.